**Choosing a slash command in the PDF Viewer plugin for Claude**

The PDF Viewer plugin for Claude provides four slash commands, alongside a skill named view-pdf and a component named "PDF" that runs on the user's computer. Each command corresponds to one kind of task with a PDF, so the choice depends on what the user wants to do with the document.

| Goal | Command | Listed description |
|---|---|---|
| Look at a PDF | /open | "Open a PDF in the interactive viewer" |
| Work out markup jointly | /annotate | "Collaboratively annotate a PDF — propose markup, review together, iterate" |
| Complete a form | /fill-form | "Fill PDF form fields interactively with live visual feedback" |
| Add a signature or initials | /sign | "Place a signature or initials image on a PDF" |

When the aim is simply to bring a document up in the interactive viewer, /open is the command for it. A user who wants markup on the document chooses /annotate, which is collaborative: markup is proposed, reviewed together, and then iterated on.

Form fields call for /fill-form, which fills them interactively and gives live visual feedback as it does so. For signing, /sign places an image on the PDF, and that image can be either a signature or initials.